**Q: My Cloud gateway session in Claude Code ran out. How do I get connected again?**

Run `/login` in Claude Code. When a Cloud gateway session expires, the message states the fix directly:

```
Cloud gateway session expired — run /login to reconnect.
```

Two other gateway messages sit in the same category, authentication errors:

```
Cloud gateway <url> no longer accepts this session
Gateway refused the request
```

In the first of those two, `<url>` stands for the address of the gateway. Neither of those two lines names a command, so look them up under authentication troubleshooting for Claude Code. The expired-session message is the one that explicitly tells you to reconnect with `/login`.